A ski-resort booking agent on Claude Mythos 5.2 has a `check_lift_status` tool whose description is regenerated whenever the resort opens new terrain. Guests who are halfway through a chat then hit errors.

The set of `tools` is part of what preserved thinking records in each `thinking` block's `signature`, so changing a definition under the same name invalidates earlier reasoning. Claude Mythos 5.2 enforces this check by default.

The remedy on the Claude API depends on which beta is available. With `inline-tools-2026-09-15`, the agent sends the changed definition by value. Without it, the recommendation is to freeze each tool's text for the life of the conversation: store the definition that the chat started with and replay it on every request. Guests in ongoing chats then get a stale but valid description, and new conversations start with the updated one.